**Top of `Program.cs` for a batch console app**

*Empty project, want to try Claude's Message Batches API with the Anthropic C# SDK. I've typed `using Anthropic;` and assumed that's the lot. Is it?*

Two more Anthropic namespaces belong there: `Anthropic.Models.Messages` and `Anthropic.Models.Messages.Batches`. A full batch program also draws on three from .NET. `System` covers `Console` and `TimeSpan`, `System.Linq` helps filter the content blocks, and `System.Threading.Tasks` supplies `Task.Delay` for polling. After the directives, create the client with a target-typed `new()`:

```csharp
using System;
using System.Linq;
using System.Threading.Tasks;
using Anthropic;
using Anthropic.Models.Messages;
using Anthropic.Models.Messages.Batches;

AnthropicClient client = new();
```

From there, the batch methods `Create`, `Retrieve` and `ResultsStreaming` are reached through `client.Messages.Batches`.